A junior banker, Mei, has to show how a listed company is valued relative to similar businesses, and her manager wants the work in a spreadsheet rather than in prose.

This job is called a comparable company analysis, and the Market Researcher plugin in the Claude marketplace has a component that builds one: `comps-analysis`. According to the plugin's listing, its analyses contain operating metrics, valuation multiples and statistical benchmarking, and they come in Excel/spreadsheet format, which meets the manager's requirement. The listing names public company valuation as one of the uses, and that is Mei's case. It also calls the analyses "institutional-grade"; that wording is the listing's own description of the component.